**Q: One identity provider signs people in to both our low-trust and high-trust self-hosted Claude Managed Agents deployments. Which SSO settings keep them separate?**

Check three things in each deployment's single sign-on setup.

1. `audiences`: give each deployment entries that no other deployment lists. A deployment then refuses tokens meant for the others.
2. Role grants: in each trust level's deployment, give a role only to the callers who are allowed at that level.
3. `default_role`: set none in these deployments.

The role rules matter because every caller with a role can run sessions in every environment of that deployment, with whatever network and files the environment's workers can reach.